A platform engineer at a logistics company has a router in front of several specialist subagents and wants to move toward a single agent without losing track of what was decided along the way. Anthropic's single-agent-loop-kit repository on GitHub, a reference implementation that is not maintained, includes a fill-in template for this job at `skill/templates/PLAN.md`, titled "Single loop plan".

The header has two lines to complete: the audit date, and the repo and commit, with "not a git repo" as the entry when there is no commit to give. Eight sections follow in this order: Status, Verdicts, Prompt notes, Evals, Worklist, Changes, Open questions for owners, and "Left as it is, and why". Because the decisions, measurements and unresolved questions sit in one file, she can see where the migration stands by opening it.